**Q: A coworker's notes say I need to press Enter three times in Claude Code's `/hooks` screen to see a hook. I only need one. Are the notes wrong?**

They describe the older layout. Claude Code 2.1.286, released on September 30, 2026, changed `/hooks` to open on a single list of your configured hooks, grouped by event. That cut viewing a hook down to one Enter instead of three.

So type `/hooks`, find the hook under its event in the list, and press Enter once to view it. If your coworker still has to press Enter three times, compare the output of `claude --version` on both machines, since theirs may predate 2.1.286.